**I keep retyping the same artifact request. Is there a shortcut?**

*Every pull request, I paste this into Claude Code so it publishes a review page on claude.ai, and honestly I'm tired of digging it out of my notes:*

```text
Make an artifact that walks through this PR with the diff annotated inline.
```

Turn that prompt into a skill. In Claude Code, an artifact prompt that you reuse can be made into a skill, and you can then invoke it as a command instead of pasting the text each time. The result is still an artifact, a live and interactive page that stays private to you until you share it. Artifacts are available on Pro, Max, Ultra, Team, and Enterprise plans.